# Decision Guide: Which skill-creator Reference File Applies?

The skill-creator skill, part of a plugin in Anthropic's claude-plugins-official GitHub repository, helps users create, improve and measure skills with Claude. Besides its `SKILL.md`, it keeps supporting files in two directories, `agents/` and `references/`. The right file depends on what Claude needs at that moment.

**Is a subagent about to be spawned?** A subagent is a helper agent that Claude starts for a specific job. Instructions for the specialized ones are in `agents/`, which contains `agents/grader.md`, `agents/comparator.md` and `agents/analyzer.md`. The skill directs Claude to read them when it needs to spawn the relevant subagent.

**Do two outputs need to be judged against each other?** The file to read is `agents/comparator.md`, which explains how to carry out a blind A/B comparison between the pair. On Claude.ai the skill says to skip blind comparison, because it requires subagents and Claude.ai has none.

**Has one version already won, with the reason still open?** That case belongs to `agents/analyzer.md`, whose topic is analyzing why one version beat another.

**Is the question about a file's format?** Then the answer is outside `agents/`. The `references/` directory carries additional documentation, and its `references/schemas.md` sets out the JSON structures for evals.json, grading.json and other such files.

| Need | File |
|---|---|
| Blind A/B comparison of two outputs | `agents/comparator.md` |
| Explanation of why a version won | `agents/analyzer.md` |
| JSON structures | `references/schemas.md` |